**bedrock-runtime user here. Which Claude models think between tool calls?**

On Amazon Bedrock (bedrock-runtime), interleaved thinking, the name for reasoning between tool calls, is available in the Messages API across five families. For Claude Fable, the versions are 5.2, 5.1 and 5. Claude Mythos is covered at 5.2 and 5.1. Claude Opus has it at 5.6, 5.5, 5, 4.8, 4.7 and 4.6, Claude Sonnet at 5.6, 5.5, 5 and 4.6, and Claude Haiku at 5.5.

Two more models have it in beta: Claude Opus 4.5 and Claude Haiku 4.5. Both interleave only with the deprecated extended thinking and the beta header `interleaved-thinking-2025-05-14`.